Yuki is handing a loaner laptop back and runs `/logout` in Claude Code first. The security lead asks whether that also ended her session on the company's gateway, which runs from the `claude` binary with `claude gateway --config gateway.yaml`.

It did not. `/logout` deletes the gateway credential from the developer's machine. Claude Code can also notify a gateway that advertises a `revocation_endpoint` in its discovery document, but the Claude apps gateway server in the `claude` binary advertises none. A sign-out from that server ends the session on the developer's machine only.

For Yuki's purpose, the laptop no longer holds her gateway credential. If the security lead needs sessions forced out on the server side, the way to do it on the Claude apps gateway is JWT secret rotation.